**Worked example: turning on dynamic workflows on the Pro plan in Claude Code**

Dana uses Claude Code on the Pro plan and wants dynamic workflows, the multi-agent workflows that Claude writes. Pro is the plan where they start off; on other plans they are on while `enableWorkflows` is unset.

She opens `/config` and switches on the row labeled **Dynamic workflows**. Claude Code records the choice in her user settings, `~/.claude/settings.json`:

```json
{
  "enableWorkflows": true
}
```

Should she later switch the row off again, she is back at the Pro default, and Claude Code deletes the key instead of storing a value.

**A session without workflows.** One afternoon she launches Claude Code with the environment variable `CLAUDE_CODE_DISABLE_WORKFLOWS` set. Workflows are off for that session alone. Her saved `true` remains in the file but can't bring them back while the variable is set.

**A project that overrides her.** She then works in a repository whose `.claude/settings.json` contains `"disableWorkflows": true`. Two things change. Workflows are off, because `disableWorkflows` outranks `enableWorkflows`. An organization's workflows policy would outrank it too, and `enableWorkflows: true` never wins while any source turns workflows off. The **Dynamic workflows** row is also gone from `/config`: Claude Code hides it whenever a source other than her user settings sets `disableWorkflows` to `true` or sets `enableWorkflows`.

Writing `"disableWorkflows": false` is no remedy for the environment variable case. When either the variable or `disableWorkflows` turns workflows off, the other can't undo it.